**Troubleshooting: an MCP tunnel pod won't reconnect after a node drain**

*Applies to:* MCP tunnels on Claude Platform (research preview), installed with Anthropic's Helm chart and provisioned manually, meaning `setup.enabled: false` and a tunnel token you copied from the Claude Console.

*Symptom:* The tunnel worked all morning. Kubernetes then drained a node, and the rescheduled `mcp-tunnel` pod never reconnected.

*First look:* Two containers in the Deployment write logs worth reading, the proxy and cloudflared. Pull both:

```bash
kubectl -n mcp-tunnel logs deploy/mcp-tunnel -c mcp-proxy
kubectl -n mcp-tunnel logs deploy/mcp-tunnel -c cloudflared
```

*Cause to rule out:* Ask whether anyone clicked **Rotate token** on the tunnel's detail page in the Console. That click kills the current token at once. Any pod that restarts while still holding the old token, whether after a drain, an eviction or an OOM kill, cannot reconnect. The exposure lasts until the Secret carries the new token and the rollout has finished.

*Fix:* Write the new token into the Secret and restart the Deployment:

```bash
kubectl -n mcp-tunnel create secret generic mcp-tunnel-token \
  --from-literal=tunnel-token='eyJ...' --dry-run=client -o yaml | kubectl apply -f -
kubectl -n mcp-tunnel rollout restart deploy/mcp-tunnel
```

*Prevention:* Treat the Console click and these two commands as one operation, and update `mcp-tunnel-token` promptly after rotating. If even that short window is more than your availability target allows, move the release to programmatic access, where the chart's setup component authenticates through Workload Identity Federation and the chart performs the rotation atomically.